Ingrid looks after a legacy server still on Ruby 3.0 and wants to add a Claude-powered feature there. She asks whether the interpreter must be upgraded first.

It must. Version 0.1.0-alpha.1 of the Anthropic Ruby SDK (anthropic-sdk-ruby), released on 2025-04-08, raised the minimum supported Ruby version to 3.1, the oldest non-EOL version at the time, as a breaking change.

That release included other breaking changes that matter for code written earlier: a flatter error hierarchy, tagged enums in Sorbet type definitions, encoding objects in multipart encoding as JSON, and this style of iteration on `Stream`s:

```ruby
for item in stream
  puts item
end
```

Ingrid should upgrade Ruby before installing the SDK, then review any older `rescue` clauses against the flatter error hierarchy.